The zero data retention (ZDR) details for the browser use tool on Claude Platform describe it as a client-side tool. Claude requests actions such as `navigate` or `screenshot`, and your application carries them out with its own browser automation. Anthropic does not run those browser actions, and it does not retain page content beyond standard API handling. The tool's ZDR status is "Eligible," with the exception that restrictions apply to Covered Models.